An escalation field that means "consult" instead of "route for approval" is what a solo practitioner or a small firm without hierarchy gets in the regulatory-legal plugin's practice profile. Such a user is not taken through escalation-chain questions or asked who approves the response to a material gap. The interview asks when they bring in a colleague or outside counsel for a second opinion. This branch belongs to `/regulatory-legal:cold-start-interview`, published in Anthropic's claude-for-legal repository.